The deprecated `output_format` parameter gets a 400 error from Claude Sonnet 5.6 when the `structured-outputs-2025-11-13` beta header is absent. Code migrating from Claude Sonnet 4.5 or Claude Haiku 4.5 should move the parameter's value to `output_config.format`. The SDK spellings differ: `output_config.format_` in Ruby, `outputConfig.format` in Java and PHP, and `OutputConfig.Format` in C# and Go. For a request body held in a Python dictionary named `body`, the move looks like this:

```python
body.setdefault("output_config", {})["format"] = body.pop("output_format")
```